A Claude data export is the copy of account data that individual users on the Free, Pro, Max, and Ultra plans can request. It contains conversation data, the user data for the account, and any voice recordings the person has shared with Anthropic. Two things are missing from it: the original files the user uploaded are not included, and the saved Personal Finance dashboard is not yet part of the export.